A developer who uses Claude Code through Amazon Bedrock, Microsoft Foundry, or Google Cloud's Agent Platform and asks for the cloud review receives a local review, run inside the current session. Claude Code makes this substitution because those three providers don't have the deeper cloud review available. The findings therefore come from a local review even though the developer typed `/code-review ultra`. The unavailable feature is called ultrareview.